# Worked example: sharing a formatter plugin across a repository

Priya wants everyone who clones her team's repository to use the Claude Code plugin `formatter`.

**First consideration: scope.** `claude plugin install <plugin>` (short alias `i`) installs from one of her marketplaces. Its `-s, --scope` flag names the settings file to write and takes `user`, `project`, or `local`. The default is `user`, so sharing requires her to ask for `project` explicitly.

**Second consideration: the name.** Two of Priya's marketplaces both offer a plugin called `formatter`. A bare name is a valid argument in general, but with a duplicate she uses the qualified `name@marketplace` form.

```bash
claude plugin install formatter@my-marketplace --scope project
git add .claude/settings.json
git commit -m "Share formatter plugin"
```

**Her teammate's part.** Committing `.claude/settings.json` is half the job. Marco clones the repository, adds the `my-marketplace` marketplace himself, and then runs the identical install command in his own clone:

```bash
claude plugin install formatter@my-marketplace --scope project
```

**Running it twice.** Unsure whether it worked, Marco repeats the command. Claude Code answers:

```text
Plugin "formatter@my-marketplace" is already installed (scope: project)
```

The exit code is `0`, so this counts as success even though nothing new was installed. A declined confirmation would look different. Had the marketplace entry run a command to install the plugin and Marco refused it, he would have seen `Aborted.` with exit code `1`.

**Later.** When Priya moves on to `claude plugin update`, the same three scope values apply, and that subcommand also accepts `managed`.